A language-tutoring app uses `claude-haiku-4-5-20251001` for quick vocabulary drills and `claude-opus-4-8` for essay feedback. Its developer wants both features to remember which grammar mistakes a learner repeats, and he worries that only one of the two models can keep notes between lessons.

Model choice is no obstacle here. Claude's memory tool, which stores and retrieves information across conversations in a directory of files, is available on all models through the Messages API. The drill feature and the essay feature can each send requests to `/v1/messages` with the `memory` tool. The tool is client-side: Claude asks for a file operation under `/memories`, and the tutoring app performs it against its own storage and replies with a `tool_result` block. Changing which Claude model handles a lesson therefore does not cost the app access to the memory tool.